No background job is launched until the input passes a check in Anthropic's Python loop for async tools on the Claude Messages API. When the `package` value is absent or isn't a string, Claude gets "Missing input: package" marked as failed. A string value is recorded, `executor.submit(run_tests, package)` hands the work to a `ThreadPoolExecutor`, and the returned `tool_result` has `"status": "running"`. All of this happens in the function `start_tests`, whose check looks like this:

```python
package = tool_input.get("package")
if not isinstance(package, str):
    return {
        "type": "tool_result",
        "tool_use_id": tool_use_id,
        "content": "Missing input: package",
        "status": "failed",
    }
```